**Q: If Claude Haiku 5.5 declines a request on safety grounds, how do I detect it? And I figured the Claude API would just retry it on another model for me, right?**

Detection is straightforward: look at the `stop_reason` field, which says why the response ended. On Claude Haiku 5.5, safety classifiers can return this value:

```json
"stop_reason": "refusal"
```

Your second assumption is wrong for this model. Claude Haiku 5.5 has no server-side fallback, so the API will not pass the refused request to a different model on your behalf. Whatever should happen next has to live in your application code. In a high-volume extraction pipeline, for example, add a branch that checks for `refusal` and records that item separately from normal results.